**Q: The toggle says "EFS eligible", so surely it only affects EFS and zero data retention has its own flag?**

The label is narrower than what the mark does. On Claude Platform, a single eligibility mark on a customer's user profile covers both Enterprise Frontier Safeguards (EFS) and zero data retention (ZDR).

That changes how you end EFS for a customer whom you'll serve with ZDR: leave the mark in place and only move their traffic off EFS. Route their requests to the workspace for ZDR traffic, unless the rules for stopping ZDR apply, and keep sending their user profile ID. Removing the mark is the step for customers who won't be served with ZDR.